Halfway through adding Claude to his restaurant group's Slack, the general manager gets impatient and tries it out. He has paired the workspace, so he types `@Claude` with a question about next week's schedule. A notice comes back that starts "Claude isn't on in this channel yet."

He has tested too early. Claude Tag, the product that lets people mention `@Claude` in Slack, isn't turned on until the **Launch Claude Tag** step of setup is finished. A mention sent while setup is still in progress gets this notice in place of an answer.

He returns to setup at `claude.ai/admin-settings/claude-tag`, completes **Launch Claude Tag**, and then mentions `@Claude` again. The wording of the notice matters when diagnosing it: a channel that is turned off after launch gets a different notice.